**Reference card: mounting a local file in a Managed Agents session (PHP)**

A file on your machine reaches a Claude Managed Agents session in two moves. An upload turns it into a file ID, and session creation mounts that ID at a path.

| Step | Call | Key inputs | Result |
|---|---|---|---|
| Upload | `$client->files->upload(...)` | `file:` built by `FileParam::fromResource` | `$file->id` |
| Mount | `$client->beta->sessions->create(...)` | `resources:` with a file ID and mount path | `$session` |

**Classes to import**

- `Anthropic\Core\FileParam` has `fromResource`, which wraps an open PHP file handle together with its `contentType`.
- `Anthropic\Beta\Sessions\BetaManagedAgentsFileResourceParams` describes one mount through `::with(fileID: ..., mountPath: ...)`.

**Complete form**

```php
use Anthropic\Beta\Sessions\BetaManagedAgentsFileResourceParams;
use Anthropic\Core\FileParam;

$csvPath = 'data.csv';
$file = $client->files->upload(
    file: FileParam::fromResource(fopen($csvPath, 'r'), contentType: 'text/csv'),
);

$session = $client->beta->sessions->create(
    agent: $agent->id,
    environmentID: $environment->id,
    asyncTools: ['type' => 'enabled'],
    resources: [
        BetaManagedAgentsFileResourceParams::with(
            fileID: $file->id,
            mountPath: '/data.csv',
        ),
    ],
);
```

**Points to remember**

- The two calls start from different places on the client. The upload hangs off `$client->files`, while session creation lives under `$client->beta->sessions`.
- `$csvPath` names the file on your side. `mountPath` names where it appears for the session, here `/data.csv`.
- Anthropic's example supplies four named arguments to `create`: `agent`, `environmentID`, `asyncTools` (set to `['type' => 'enabled']`) and `resources`.
- The agent must exist before the session does. Agents are persistent, so create one once and pass its stored ID to each new session.
- The `::with()` call as written needs PHP SDK 1.0.0 or later. Earlier versions require a `type:` argument on most `::with()` calls.